**`data_residency` in a Claude API Workspace object**

`data_residency` is a nested object in the Workspace returned by Get Workspace, the beta Claude API endpoint at `GET /v1/organizations/workspaces/{workspace_id}`. It contains three fields: `allowed_inference_geos`, `default_inference_geo` and `workspace_geo`. The example response sets them to `"unrestricted"`, `"global"` and `"us"` respectively:

```json
"data_residency": {
  "allowed_inference_geos": "unrestricted",
  "default_inference_geo": "global",
  "workspace_geo": "us"
}
```